**`prompt` versus `system` for cached content in `$.model.complete`**

`prompt` is the default home for static content that a Claude Code mod's `$.model.complete` calls share and want cached. Put that content at the start of `prompt` instead of in `system`. The exception is when you know the requests go directly to the Claude API, with an API key or a Claude subscription; there, either field works. For a mod that other people run, use `prompt`, since you don't choose their provider.

```javascript
// RULES is your own static string; arrays need Claude Code v2.1.292 or later
prompt: [{ text: RULES, cache: true }, { text: e.args }],
```